Knitters talk through sweater adjustments with a pattern assistant for dozens of turns. Its developer let the server hold the conversation and now wants every turn cached, without marking individual messages.

Message threads, the Messages API beta (header `message-threads-2026-08-12`) that stores the conversation between requests, cache nothing on their own. To cache each turn, send a top-level `cache_control` on every request, from the create request through each continue request. It is a fixed field, which means it stays the same across the thread; a change to fixed fields returns a 400 `thread_fingerprint_mismatch`. The API applies it to the last cacheable block of each request's `messages`.

The first short exchanges may show no caching. Nothing is cached until the full conversation, together with `system` and `tools`, reaches the minimum cacheable length. The top-level field also counts as one of the 4 breakpoints that a request with `thread` can carry.